**Create a Memory (Amazon Bedrock beta API)**

Create a Memory is the operation in the Memories (Amazon Bedrock) beta API that makes a new memory in a memory store. Its HTTP method is POST, and its path names the store through the `{memory_store_id}` placeholder. No memory ID appears in the path, which ends at `memories`:

```
POST /anthropic/v1/memory_stores/{memory_store_id}/memories
```